**It's well past the usual afternoon-UTC arrival time and yesterday's connector usage still isn't there. Is that my bug or Anthropic's? (Claude Enterprise Analytics API)**

It may be neither yet. Engagement and adoption data typically lands by about 13:00–13:30 UTC the next day, but it arrives later when an upstream data pipeline runs late, and exact freshness varies by query. Don't treat that window as a fixed time. When you request a date that isn't available yet, the API returns a 400 error that names the most recent available day, so read the error to see where things stand. A gap that runs well past the typical 1-day lag usually points to a data pipeline failure on Anthropic's side. Contact support if it persists.